Four warehouses, four clusters, and a spreadsheet that was about to get four separate rows of certificate authority (CA) expiry dates: that was the draft plan at a sporting goods wholesaler giving Claude access to each site's picking system. The infrastructure developer would rather have one CA serve all four.

MCP tunnels in Claude Enterprise support that through your own certificates. A setup token doesn't allow several clusters to share one CA, so that option is ruled out. The developer creates the CA instead, and an Owner (Owner or Primary Owner) adds it in claude.ai. A tunnel stack set up this way needs a connect token, but no setup token and no access to `api.anthropic.com`.

Sharing the CA doesn't remove its expiry. Under any certificate option, the CA has to be replaced in time.